Where should the customer records live? A team building a compliance-training quiz maker serves employers with Claude, runs internal experiments as well, and may route traffic through a cloud platform. They want Anthropic to tell employers apart, but they don't know where to register them.

The records are Claude Platform user profiles, one per end customer, created with `POST /v1/user_profiles`. They are created in the organization that serves the end customers, here the one handling the employers' traffic.

Using Claude through a cloud platform changes this. That platform determines which organization holds the user profiles and how their `uprof_` IDs are sent, so the team should read the guidance on using user profiles on a cloud platform before creating the first one.

Whether the internal experiments need an organization of their own is a question for the team's account team, or for Anthropic support if they have none.